Everything off except what you name: that is the setup to use when Claude should get only a chosen few tools from a remote Model Context Protocol (MCP) server. In the MCP connector, a Messages API beta, the toolset-wide default disables the server's tools and individual entries bring back the ones you want:

```json
{
  "type": "mcp_toolset",
  "mcp_server_name": "google-calendar-mcp",
  "default_config": {"enabled": false},
  "configs": {
    "search_events": {"enabled": true},
    "create_event": {"enabled": true}
  }
}
```

A tool stays disabled unless `configs` enables it, so only the two calendar tools shown are active. The name for this `mcp_toolset` pattern is allowlist.